**Why a two-install tunnel can lack room for a new CA**

One plus one already equals the maximum on a Claude Enterprise MCP tunnel. The tunnel stores no more than two certificate authorities (CAs), so once it has two, a CA replacement has nowhere to go. A deployment ends up in that state when the tunnel stack is installed twice, for example on an old cluster and on a new one, and both installs have a setup token, each contributing its own CA. The recommended alternative is sharing your own CA between the clusters.